# Troubleshooting: Claude Code starts without Code Mode

**Symptom.** You turned on Code Mode, the experimental feature in which Claude writes JavaScript to make tool calls, but the session isn't using it. You may see the reason `it isn't open to your account yet`, or no reason at all.

**Check the version first.** Code Mode needs Claude Code v2.1.323 or later, on either release channel. An older version starts without the feature, and it may or may not show that message. Run `claude --version` to see what you have and `claude update` to move forward.

**Check for a mod that hooks tool calls.** With such a mod, the minimum rises to v2.1.327. If you're on the `stable` channel and an update doesn't reach that version, switch to the `latest` channel.

**Check where and how Claude Code is running.** Code Mode requires an interactive `claude` session in a terminal. The VS Code panel, the Desktop app, and cloud sessions don't support it. The installation must be the native build of Claude Code, and a Windows machine also needs Git for Windows.

**Check the model.** The supported models are Claude Opus 5.5, Sonnet 5.5, Haiku 5.5, Fable 5.2, and later ones. A deployment name or an application inference profile may not reveal which model it points to. If you select the model that way, ask whoever manages the name whether it points to a supported model.

**Check your settings.** Some settings prevent Code Mode from starting. One example is an API key helper used on a direct connection to Anthropic.